An independent developer, Ravi, is about to submit his Claude Code plugin to Anthropic's directory. He would like his build to stop on anything that would get the submission turned down, before he sends it in.

`claude plugin validate` has an option for this case:

```bash
claude plugin validate ./my-plugin --profile directory
```

With `--profile directory`, the run fails when the checks against Anthropic's directory find a problem that would get a submission refused. The exit code is `1`, and the verdict line starts `Validation failed (--profile directory`. Without the option, those findings, such as a missing README, are listed under `Plugin directory checks for` but don't change the verdict or the exit code.

The option requires Claude Code v2.1.305 or later. The findings come from a subset of the checks that the directory runs on a submitted plugin.